**Design review: adopting message threads in a Claude API agent**

*Proposal.* The team wants to move its agent to message threads, a beta feature that stops the resending of the conversation while a thread lasts. The plan also removes `cache_control`, the field that drives prompt caching, and adds context editing, a token-hygiene feature, to cut costs further.

*Comment 1: keep `cache_control` on every request.* Threads reduce time to first token. They do not reduce cost, because the model still reads the entire conversation on each turn. Prompt caching works differently. It leaves resending alone and changes the price: the cached prefix is billed at the cache-read rate, a tenth of the input price or less depending on the model, and new content pays the 1.25x cache-write rate. Our turns come seconds apart, well inside the default 5-minute cache lifetime, so most of our tokens earn that discount today. Dropping caching would give it up.

*Comment 2: the context editing plan conflicts with threads.* Most context editing is unsupported on threads, and so is compaction on demand. One form of threshold compaction, which compacts the conversation at a token threshold, is accepted on the Claude API, Claude Platform on AWS and Claude in Microsoft Foundry.

*Comment 3: don't budget a saving from context editing.* Anthropic measured it on two runs. On the short one it cost more than it saved, and on the long one it changed nothing. Any gain would have to be shown on our own traffic.

*Outcome.* Threads are approved as a latency improvement with caching retained. Context editing is removed from the proposal.